The promised date on a job is frequently limited by vendor work such as heat treat, plating or coating rather than by machining. A quote therefore records the extra lead time that this work brings, together with the vendor's price and the date of that price. These items make up the outside processing line, one of seven cost lines in the `quote-build` skill of Anthropic's Claude for Manufacturing plugin.